**The OpenLens tool set for Claude, compared by group**

OpenLens, a Claude plugin marketplace listing that measures how a brand shows up in AI-generated answers, names 24 tools for Claude. They can be sorted into three groups by what they act on.

| Group | Tools | Count |
|---|---|---|
| Adding or removing items | `add_competitors`, `add_prompt_attributes`, `add_prompts`, `add_topics`, `archive_prompt_attributes`, `delete_competitors`, `delete_project`, `delete_prompts`, `delete_topics` | 9 |
| Retrieving visibility data | `get_mentions`, `get_citations`, `get_topic_visibility`, `get_prompt_performance`, `get_prompt_results`, `get_attribute_breakdown`, `get_engine_patterns` | 7 |
| Runs, audits, schedule and documentation | `get_run_status`, `cancel_run`, `get_schedule`, `get_readiness_run`, `get_ai_index_coverage_run`, `get_content_audit_status`, `get_content_audit_results`, `docs_search` | 8 |

The first group is the largest. Competitors, prompts and topics each have a matching pair of tools, one beginning with `add_` and one with `delete_`. Prompt attributes break that pattern, because `add_prompt_attributes` is paired with `archive_prompt_attributes`. The remaining member of the group is `delete_project`.

Every tool in the second group begins with `get_`. Their names cover mentions, citations, topic visibility, prompt performance, prompt results, an attribute breakdown and engine patterns.

The third group is more mixed. Six of its tools also begin with `get_`, including two for content audits, one named for status and one for results. The two exceptions are `cancel_run` and `docs_search`.